**Q: How does the client-review skill split up the time in a client meeting?**

The Talking Points step of the client-review skill, part of the meeting-prep-agent plugin in Anthropic's anthropics/financial-services repository, has Claude generate an agenda with five timed parts:

1. Market overview takes 2-3 min and gives brief macro context and outlook.
2. Portfolio performance takes 5 min and answers how the portfolio did and why.
3. Allocation review takes 5 min and asks whether any rebalancing is needed.
4. Planning updates take 5-10 min, the widest range on the agenda.
5. Action items take 5 min and settle what will be done before the next meeting.